A car-wash chain moved its review-reply service to identity-provider sign-in at two sites. At the first, the Anthropic SDK reports missing credentials. At the second, calls succeed, but through the old API key. Neither site ever attempts the token swap.

Both symptoms trace to the environment that the SDK reads for Workload Identity Federation, the exchange of a JWT for a short-lived Anthropic token.

The missing-credentials report appears when no profile is active and one of three settings is unset: `ANTHROPIC_FEDERATION_RULE_ID`, `ANTHROPIC_ORGANIZATION_ID`, or the token (`ANTHROPIC_IDENTITY_TOKEN_FILE` or `ANTHROPIC_IDENTITY_TOKEN`). The first site sets all three or configures a profile.

At the second site, `ANTHROPIC_API_KEY` is still set. It wins precedence over federation, as `ANTHROPIC_AUTH_TOKEN` also does, so both should be removed:

```bash
unset ANTHROPIC_API_KEY
unset ANTHROPIC_AUTH_TOKEN
```